Only three minutes have gone by since the last stored response, yet the Claude Messages API can no longer continue the conversation it was holding. That outcome is possible, because the server keeps conversations on a best-effort basis and may drop one early. The expected span is 5 minutes after the most recently stored response, and applications should plan for that while staying ready for less. These rules describe message threads, a beta feature enabled with the `message-threads-2026-08-12` header.